**Q: I added `inference_geo` to our shared Claude API wrapper, figuring older models would just ignore it. Now calls to our pre-4.6 models fail. What happened?**

Older models reject the parameter. `inference_geo`, which selects where model inference runs (`"us"` or `"global"`), is supported only on Claude 4.6 and later models. A request that includes it for a model older than Claude 4.6 returns a 400 error.

Change your wrapper so that it adds `inference_geo` only when the target model supports it, such as `claude-opus-4-6`, `claude-sonnet-4-6`, or `claude-opus-5-6`, and leaves it out entirely for earlier models. On the billing side, those earlier models are charged at standard pricing. The 1.1x multiplier for US-only inference belongs to Claude 4.6 and later models.